**Reacting to incremental text and JSON in a TypeScript stream**

To act on output as it streams, code can listen for the small pieces, called deltas, that the Anthropic API sends. The Anthropic TypeScript SDK separates them by kind on a `MessageStream` (created with `anthropic.messages.stream()`), and each handler gets the new piece first and a snapshot second. Pieces of text arrive as `textDelta` with `textSnapshot`, both strings, through the `text` event. Pieces of JSON arrive as the string `partialJson` with an `unknown`-typed `jsonSnapshot` through the event called `inputJson`.

```ts
stream.on('text', (textDelta, textSnapshot) => {
  console.log(textDelta, textSnapshot);
});
stream.on('inputJson', (partialJson, jsonSnapshot) => {
  console.log(partialJson, jsonSnapshot);
});
```